**Timeline of a deploy: one warm-up call and the quiet minutes after it**

A tutoring chat app on the Claude API streams its replies from `claude-opus-5-6` and has a large shared system prompt. It uses the default 5-minute prompt cache.

**07:50, worker boots.** Using the Python SDK, the worker sends a pre-warm, a request that writes the cache and generates nothing.

```python
client.messages.create(
    model="claude-opus-5-6",
    max_tokens=0,
    thinking={"type": "adaptive"},
    output_config={"effort": "high"},
    system=[{
        "type": "text",
        "text": SYSTEM_PROMPT,
        "cache_control": {"type": "ephemeral"},
    }],
    messages=[{"role": "user", "content": "warmup"}],
)
```

Student chats run with adaptive thinking at high effort, so the call repeats those `thinking` and `effort` values to make the warmed entry match. Streaming is left off even though the chats stream, since `stream: true` together with `max_tokens: 0` is an `invalid_request_error`.

**07:50, response.** It holds `content: []` and `stop_reason: "max_tokens"`. Under the older `max_tokens: 1` workaround there would have been a single-token reply to discard. The zero-token call bills no output tokens and states its intent clearly.

**07:55, nobody has logged in.** Pre-warming grants no extra lifetime, and the entry has reached its TTL.

**08:05, first student.** The request finds no cached prefix and waits for a cold write.

**The adjustment.** The gap between boot and traffic was longer than the TTL, which leaves two remedies. The worker can repeat the warm-up at least every 5 minutes during the idle stretch, or it can use the 1-hour TTL (`ttl: "1h"`) and re-warm less often. Once students send requests less than 5 minutes apart, their own traffic keeps the entry alive and scheduled re-warms are unnecessary.